Every morning a fund accountant finds that the firm's main books disagree with the detailed records for the previous trading day. She spends hours locating each mismatch, working out why it happened and sending it to someone for approval.

Anthropic's anthropics/financial-services repository has a template for this, `gl-reconciler`, in the financial-analysis vertical. It finds breaks (mismatches between the general ledger, or GL, and the subledger), traces the root cause and routes them for sign-off. As a Claude Managed Agent it responds to a steering event, an instruction sent to its session:

```
Reconcile GL vs subledger, trade date <D>, classes: <list>
```

The leaf workers, which are the subagents under the main agent, are reader, critic and resolver, and resolver is the only one with the `Write` tool. Anthropic states that the repository's agents do not post to a ledger.